Total input and output tokens for one model, one month, or one API key can be read in the Claude Console by setting the matching filters. The totals reflect the current selection, and a chart plots the input and output token counts as well. Both the chart and these usage statistics belong to the Usage page at platform.claude.com/usage, which the Developer, Billing, and Admin roles can open.